Availability of token counting, the feature that estimates input tokens before a message goes to Claude, is stable on these platforms: the Claude API, Amazon Bedrock, Amazon Bedrock (bedrock-runtime), Claude Platform on AWS, Claude Models on Google Cloud (Anthropic managed), Claude Models on Google Cloud (Google managed) and Microsoft Foundry. On bedrock-runtime, the route is Amazon Bedrock's `CountTokens` API. The feature is also eligible for zero data retention (ZDR), with restrictions applying to Covered Models.